**My Sentry MCP server in Claude Code stopped working and seems to want me to log in again. Where do I do that?**

Do it from the `/mcp` menu. At the Claude Code prompt, type:

```text
/mcp
```

That opens the list of MCP (Model Context Protocol) servers you have configured. Select the server that uses OAuth, Sentry in your case, and sign in from that server's menu. The steps are the same for any OAuth-protected MCP server whose login has to be renewed: open `/mcp`, pick the server, and choose to sign in from the menu that appears for it.